**Why breakdown columns come back null in the legacy cost report**

Nulls in `model`, `product`, `speed`, `inference_geo`, `context_window`, `cost_type`, `token_type`, `rbac_group_id`, `slack_channel_id`, `claude_tag_category` or `claude_tag_user_id` are expected when the request did not ask for that breakdown. The legacy Claude Enterprise endpoint `GET /v1/organizations/analytics/cost_report` in the Claude API always returns these fields but fills one only if it is named in `group_by[]`. This request, sent with a `read:analytics` key, populates `model` on rows attributed to a specific model:

```bash
curl -G https://api.anthropic.com/v1/organizations/analytics/cost_report \
    -H "Authorization: Bearer $ANTHROPIC_API_KEY" \
    -d 'starting_at=2026-09-01T00:00:00Z' \
    -d 'group_by[]=model'
```

`GET /v1/organizations/analytics/cost` is the endpoint for new integrations.